`workspace_api_key_limit_exceeded` is an error code of the Claude API, paired with HTTP status 400. It indicates that the workspace has reached its limit of active API keys. In this error, `details` is a `WorkspaceAPIKeyLimitExceededErrorDetails` object that carries the code again:

```
error_code: "workspace_api_key_limit_exceeded"
```